# Questions and answers: limiting what an MCP tunnel can reach

In Claude Enterprise, two separate controls limit the outbound connections of an MCP tunnel stack installed with Helm.

**What are the two controls?**
One is IP validation inside `mcp-proxy`, the component that connects to MCP servers. It permits connections to the IPv4 addresses in `upstream.allowed_ips`, by default `10.0.0.0/8`, `172.16.0.0/12` and `192.168.0.0/16`. The other is the chart's egress policy for the tunnel pods, turned on with `networkPolicy.egress.enabled: true`.

**What does IP validation defend against?**
It is the proxy's defense against server-side request forgery. Allowing `0.0.0.0/0` takes that defense away, and so does `disable_ip_validation`.

**The proxy logged `IP validation failed`. Should I turn validation off?**
No. Leave it on and decide whether the address is legitimate, as a Kubernetes Service address outside RFC 1918 can be. Allow it only then. A custom `allowed_ips` list supersedes the defaults, so include the private ranges that your other servers use.

**Does enabling the egress policy always restrict traffic?**
It takes effect only when your network plugin enforces NetworkPolicy.

**My cluster denies egress by default. Is the chart's policy enough?**
No. You also write rules for the chart's other pods, matched on the `app.kubernetes.io/component` label. Pods labeled `cert-renew` need DNS and the Kubernetes API server. Pods labeled `setup` need those two and one more destination.

**What is the extra destination for `setup` pods?**
It is either `api.anthropic.com` on port 443 or your forward proxy.